The `name` of a user-defined tool in the Claude API should be specific about what the tool does. `get_current_weather` is a better choice than `weather`: the first states an action and the data it concerns, while the second gives only a topic. The name sits in the tool definition next to the description and the JSON Schema for inputs.

```json
{
  "name": "get_current_weather",
  "description": "Get current weather for a location",
  "input_schema": {
    "type": "object",
    "properties": {
      "location": {
        "type": "string",
        "description": "City and state, e.g., San Francisco, CA"
      }
    },
    "required": ["location"]
  }
}
```